Last sprint Mateo's team renamed several columns, and now their natural-language query tool hands Claude column names that no longer exist. The tool follows the RAG (Retrieval Augmented Generation) design of the Claude Cookbook guide "Text to SQL with Claude" (September 23, 2024), where schema entries are loaded into a vector database and the most similar ones are placed in the prompt. Those entries still describe the old schema.

The guide recommends regular updates: set up a system that updates the vector database when schemas change, so it stays current with the real database.

While rebuilding the index, Mateo can try a second suggestion, context-aware embeddings. The guide's example entries hold only a table, a column and a type. Embedding table relationships and usage patterns along with table names is a way to improve search relevance.